Nadia delivers Claude Desktop settings to contractors' laptops from a bootstrap server, and the server's address was not set by machine-scoped device management. She sends out the Google Cloud project ID, and each contractor has to approve it before it takes effect.

The key is `inferenceVertexProjectId`, a string available since Claude Desktop 1.2581.0. In Claude Desktop on 3P it holds the Google Cloud project ID for inference on Google Cloud's Agent Platform (formerly Vertex AI), and it is labeled as requiring consent. A value that a bootstrap server delivers applies only after the user approves it, unless machine-scoped device management set that server's address. The `trustBootstrapDelivery` key overrides that default.

A value set in an MDM profile, the local configuration file or the Enterprise Admin Console needs no approval, so Nadia can also set the project ID in one of those places.